# Decision guide: which keys belong in a Claude Office add-in manifest

These questions determine the keys passed to the manifest command of the claude-for-msft-365-install plugin.

**Which cloud serves the model?** Supply that path's keys only.
- Bedrock takes `aws_role_arn` and `aws_region`.
- Vertex takes `gcp_project_id`, `gcp_region`, `google_client_id` and `google_client_secret`.
- Foundry takes `azure_resource_name` with `azure_api_key`, or `azure_resource_name` plus Entra for a keyless setup.
- A gateway takes `gateway_url`, `gateway_token`, `gateway_auth_header` and `gateway_api_format`; when `gateway_api_format=vertex`, add `gcp_project_id` and `gcp_region`.

**Does the deployment need the user's Microsoft identity?** If so, set `entra_sso=1`, and the add-in gets an Entra ID token at startup. That token is Bedrock's STS web identity, the bootstrap endpoint's Bearer auth, and the carrier of per-user attributes as `extn.*` claims. Grant admin consent beforehand, since each user otherwise sees a Microsoft consent dialog on first open. For static gateway config or Vertex with Google OAuth, leave it off.

**Must the token's `aud` claim match an app in your tenant?** The token is normally requested as Anthropic's multi-tenant app, so `aud` is that app's GUID. Setting `graph_client_id=<your-app-guid>` makes it your app's GUID. The result is still an ID token with no `scp` claim, and `/claude-for-msft-365-install:consent` handles only Anthropic's default app.

**Does policy forbid consenting to a third-party app for Outlook?** Then point `graph_client_id` at your own single-tenant Entra app holding the delegated permissions Mail.ReadWrite, Calendars.Read, People.Read, User.Read and offline_access, with admin consent granted. Otherwise leave it unset, and Anthropic's multi-tenant app is used.